**The "respond directly" prompt and its limits**

This sample prompt addresses adaptive thinking that fires too often, as can happen with a large or complex system prompt:

```text
Thinking adds latency and should only be used when it will meaningfully improve
answer quality - typically for problems that require multistep reasoning. When in
doubt, respond directly.
```

Depending on the model, effort can be the better control. On Claude Fable 5.2, lower effort instead; in Anthropic's testing, an answer-directly instruction didn't stop its thinking at `medium` effort and above. On Claude Sonnet 5.6, begin at `low` effort, then add the prompt tested on that model for further reduction.